An editor at a finance publication was reviewing a draft that quoted odds from several betting platforms. She wanted some basic context on each platform, such as where it is based and how a data provider rates it, so that the article could describe its sources properly.

Lukka Prediction Markets Data MCP attaches venue-level details to the prediction market data it brings to Claude. Every venue in the connector carries four pieces of information: its Lukka VASP identifier, its classification, its jurisdiction and a quality grade. The venues covered include Kalshi and Polymarket, among several. The editor could ask Claude about the venues behind the quoted odds and read those four attributes alongside the prices. Lukka, the company supplying the data, is a digital-asset data company that serves institutional clients.